**Q: We switched our Agent SDK service to `settingSources: []` for cloned repos. That solves the untrusted-repo problem, so we can drop the isolation work from the roadmap, yes?**

Keep it on the roadmap. Setting the Agent SDK's `settingSources` option to `["user"]` or `[]` limits which configuration the session loads, skipping the working directory's settings, hooks, and `.mcp.json` servers. Claude can still act in the directory, read its files, and be influenced by what they say. That influence is prompt injection, and a README with unusual instructions is one example of how it could arrive. When a directory's contents are untrusted, also apply isolation technologies, which run your application inside a boundary such as a sandbox, container, or VM.